**Q: Where does the single-agent-loop-kit audit write down what it finds, and in what format?**

During the audit step of Anthropic's single-agent-loop-kit skill, Claude copies `templates/inventory.tsv` from the skill's folder to `single-loop/inventory.tsv` in your repo and adds one row per agent. Each cell stays on one line, and multiple items in a cell are separated by semicolons.

The fourteen columns are `agent`, `owner`, `prompt`, `tools`, `invoked_by`, `returns`, `talks_to_user`, `context_read`, `traffic`, `chains_with`, `evals`, `verdict`, `evidence` and `confidence`.

This inventory is the backing record. The kit expects the person to read the plan rather than this file.